**reg-feed-watcher leaves the threshold alone**

The `reg-feed-watcher` skill, which belongs to the regulatory-legal plugin in Anthropic's claude-for-legal repository, filters new regulatory items against the user's materiality threshold, the setting that decides which items count as material. The skill applies that threshold but never changes it. If the filter is wrong, the user corrects it by editing `~/.claude/plugins/config/claude-for-legal/regulatory-legal/CLAUDE.md`.